A help desk technician gets a ticket about a Claude desktop extension whose status seems to have changed overnight. Before replying, she needs to work out whether her own organization took it off its approved list or whether it was blocked globally.

The Claude Compliance API separates these two lists in the feed at `GET /v1/compliance/activities`. The allowlist belongs to an organization: `desktop_extension_allowlisted` records an extension added to it, and `desktop_extension_removed_from_allowlist` records one taken off. The blocklist is global: `desktop_extension_blocklisted` records an addition, and `desktop_extension_unblocked` records a removal from it.

For her ticket, the two relevant types are these:

```http
GET /v1/compliance/activities?activity_types[]=desktop_extension_removed_from_allowlist&activity_types[]=desktop_extension_blocklisted
```

An unblock event concerns the global blocklist only; an addition to the organization's allowlist has its own activity type.